Two numbers stopped agreeing for a wine importer's supplier-research agent: the spend its own script computes from Claude responses, and the larger amount actually billed. The gap opened when the developer enabled compaction and added the advisor tool, a beta feature that lets the working model consult another model on hard decisions.

The script reads the top-level totals in each response's `usage` object. When either compaction or the advisor tool is enabled, those totals are incomplete, because some tokens are reported only in `usage.iterations`. The fix has two parts. Sum the token counts over `usage.iterations` instead of using the top-level fields. Then price every `advisor_message` entry at the advisor model's rates, and not at the rates of the model running the main loop.